A kayak rental company drafts email replies with `claude-opus-5`, passing its river guides as `search_result` blocks with citations enabled. To get a numbered reference after each claim, the developer kept only the pieces that had one. The drafts now read like disconnected fragments, with the linking phrases gone.

The Messages API returns a cited answer as several `text` blocks. Those that draw on a search result carry a `citations` array, while connecting text, such as "To set this up from scratch, you'll need to ", arrives in a block without one. Every block belongs in the output, so the renderer should walk them all and treat citations as optional. In Python, with the response JSON parsed into the dict `reply`:

```python
email = ""
for block in reply["content"]:
    if block["type"] == "text":
        email += block["text"]
        for c in block.get("citations") or []:
            email += f" [{c['source']}]"
```